Some users of Hana's Claude Code slash command have GitHub's command-line tool and some do not. She does not want to turn the second group away, since part of the command is still useful to them.

Graceful degradation, meaning continuing with reduced functionality when a tool is absent, is covered in the marketplace-considerations reference of the command-development skill (plugin-dev plugin, anthropics/claude-plugins-official). Its example builds a `FEATURES` string, adding "github" when `gh` exists and "docker" when `docker` exists, then checks the string:

```
FEATURES=""

if command -v gh > /dev/null; then
  FEATURES="$FEATURES github"
fi

if command -v docker > /dev/null; then
  FEATURES="$FEATURES docker"
fi

if echo "$FEATURES" | grep -q "github"; then
  echo "✓ GitHub integration available"
else
  echo "⚠ Limited functionality: GitHub CLI not installed"
  echo "  Install 'gh' for full features"
fi
```

Without the GitHub CLI, the command keeps running with reduced functionality, warns the user and suggests installing `gh` for full features.